**When a domain entry doesn't unblock a page in Claude Tag**

A page can stay blocked in an Anthropic-hosted Claude Tag environment even after an admin adds its host as a domain entry or covers it with a connector. Both settings act only on requests passing through Agent Proxy. Some pages are opened another way and depend on the network access setting of the channel's environment instead. Asking Claude in the thread how it tried to reach the host shows whether this is the case: such pages are the ones opened with Claude's built-in fetch tool.